**Why a click in an in-chat app can change data with no approval request**

Selecting a button in a service's app inside a Claude conversation can alter that service at once, with no approval question appearing first. The limit on such actions is the access granted at the time the connector was connected, and the tools involved are that connector's own. Knowing a button's effect before pressing it is therefore the user's job. This is the case where the action starts with the app of an interactive connector rather than with Claude.